**Is the small model good enough for lease review?**

*A colleague says summarizing is easy work, so we should default to the cheapest Claude model for our lease digests. Is she right?*

For legal documents, Anthropic recommends the opposite starting point. A legal summary has to be accurate, so the advice is to begin with Claude Opus 5.6, whose model ID is `claude-opus-5-6`.

Your colleague's idea comes second. When your documents are so long or so numerous that cost becomes a concern, a smaller model such as Claude Haiku 5.5 (`claude-haiku-5-5`) is worth trying. Build the lease digests on Claude Opus 5.6 first, and test Claude Haiku 5.5 if the bill for your volume turns out to be a problem.